"Still waiting for available capacity" on a self-hosted environment in Claude Tag means that no runner has claimed the session yet. A runner is what takes a session from the environment's queue so that it can run. The session stays in that queue and starts once a runner claims it. The fix is therefore to find out why no runner is claiming it. This differs from an Anthropic-hosted environment, where the same message needs no action.